**The Claude logo file says 24 by 24, but the web button's logo is 20. Which size goes in my mobile app's button?**

Draw it at 20 by 20 pixels beside 14-pixel text. The file `claude-logo.svg` is the logo for Claude Platform OAuth (beta) buttons built without HTML, as in mobile or desktop apps. It holds a single path filled with `#D97757`, and its root element is:

```xml
<svg xmlns="http://www.w3.org/2000/svg" viewBox="0 0 24 24" width="24" height="24">
```

The button you build takes the same colors and sizes as the web button, logo size included. If you resize it, scale everything together with the font size, except the border and the focus outline. Hide the logo from screen readers as well.